**Migration note: replacing fallback middleware with a retry in application code (Anthropic Python SDK)**

Our service sends fast mode requests (`speed="fast"`) to Claude Opus 5.5. Until now, `BetaRefusalFallbackMiddleware` passed any refused request, meaning one that the model declined, to Claude Opus 4.8 at standard speed. We are moving that logic into our own code. Claude Platform allows this: an application can spot the refusal itself and route the request to a different model.

The new flow copies Anthropic's example "Retrying a refused request on another model", which has three steps:

1. Detect the refusal in application code.
2. Send the request to a second model.
3. Keep the conversation on that second model.

Step 2 involves more than swapping the model name, since a refused request can need edits before another model takes it. Fast mode is our case. A hand-written retry deletes `speed` to run at standard speed, and keeps it only where we have fast mode on the fallback model, along with any beta that it needs.

```python
params = {
    "model": "claude-opus-5-5",
    "max_tokens": 1024,
    "speed": "fast",
    "messages": [{"role": "user", "content": "How do I prevent buffer overflows in C?"}],
}

# After our code has detected a refusal:
retry = {**params, "model": "claude-opus-4-8"}
del retry["speed"]
response = client.beta.messages.create(**retry)
print("Served by", response.model)
```

For step 3, we record `claude-opus-4-8` as the conversation's model once the retry happens, and later turns go there instead of back to `claude-opus-5-5`.

One platform caveat applies to this retry. On Claude Models on Google Cloud (Google managed), a standard-speed request that carries the `fast-mode-2026-02-01` beta returns a 400 error, so that beta must not be sent there.